During a demo, a sales engineer drags Claude Desktop into a thin strip so that her slides fit next to it. The inventory browser that opened beside the chat in rehearsal now stays among the messages.

The browser is an MCP App whose server sets `preferredDisplayMode` to `fullscreen` on the view's `ui://` resource. A view is one rendered instance of the app's UI, and this setting asks Claude to open it in the side panel without a click. When the side panel can't open, the view stays in the conversation. A narrow window is one such case. Another is a conversation where the side panel isn't available, since not every organization or conversation has it.

She should run the demo in a wider window. If Claude shows no expand button above the inline view, her organization may lack side panel access, so the app must also work without the panel.